Each morning Wen opens a new Claude Code cloud session on her analytics project and waits while several large container images download again before any work begins.

The fix belongs in the cloud environment's setup script, a Bash script that runs when a new session starts, before Claude Code launches. Wen adds one of these commands to it:

```bash
docker compose pull
```

```bash
docker compose build
```

The environment cache, a filesystem snapshot taken after setup, keeps the images, so each new session finds them on disk. Setup has to finish within roughly five minutes for the environment to be cached.

The cache stores files only, not running processes, so Claude still starts the containers in every session, with `docker compose up`. Cloud sessions require a Pro, Max, Ultra, or Team plan, or an Enterprise seat that includes Claude Code.